An internal dashboard for a video-captioning pipeline draws each agent session as a tree of workers. Extra short-lived rows keep appearing that match none of the worker agents the developer configured, and he wants to label them correctly and attach them to the right parent.

Those rows are advisor consultations in Claude Managed Agents (beta). An advisor is a model that the session's primary thread consults mid-turn, and every consultation gets its own thread. Advisor threads appear in the session's thread list with two identifying fields. The `agent` field is `{"type": "advisor", "model": ...}`, where `model` is the advisor model that he configured. The `parent_thread_id` field is set to the primary thread.

His dashboard can check whether the `type` inside `agent` equals `advisor`, show the `model` value as the label, and use `parent_thread_id` to place the row under the primary thread.